The AdisInsight connector for Claude gives access to detailed drug profiles. According to its Claude marketplace listing, these profiles include three kinds of information: a drug's development history, its adverse events and its regulatory milestones. The profiles come from the pharmaceutical drug and clinical trial intelligence database that Springer Nature powers and that AdisInsight connects to Claude.